A photography-portfolio critique tool is shutting down one product line, and its developer plans to detach the workspace's Amazon S3 bucket today, then deal with a still-open Safety Case tomorrow.

The order needs to be flipped. With customer-owned storage for Enterprise Frontier Safeguards (EFS), in beta on Claude Platform, open Safety Cases come before any bucket change:

1. Respond to each of the workspace's open Safety Cases.
2. Wait until those cases close. Sending a response isn't the finish line.
3. Only then change or remove the workspace's bucket.

The reason is the response file, which is how a Safety Case gets answered. If the bucket is changed or removed first, Anthropic might not read that file. The sequence is the same whether the workspace moves to a new bucket or stops using its bucket.